**Is there a report of Claude usage per model?**

*I inherited a Claude API integration with zero docs. Do I have to add logging to learn which models it calls?*

Claude Console can give you an audit without new logging:

1. Open the Usage page at platform.claude.com/spending/api-usage.
2. Click **Export**.
3. Read the CSV that downloads, which breaks usage down by API key and by model.

Compare the models in that file with the ones Anthropic marks as Deprecated, meaning still working but no longer recommended. Any match is a place where the application still depends on a deprecated model, and the API key on that usage helps you trace it. From there you can decide which updates to do first, ahead of each model's retirement date.